**A colleague told me to wait ten minutes after saving the EFS settings and then go live. Is the timer really from the save?**

The number is right, but the starting point isn't. For Enterprise Frontier Safeguards (EFS, in beta) on Claude Models on Google Cloud (Anthropic managed), the 10 minutes count from the arrival of the first new object under `safeguards-data/slab/` in your organization's folder of the bucket. If it lands at 14:05, the workspace gets nothing but test requests until 14:15, and real traffic stays on your existing workspaces until then.

One exception applies. When another workspace already sends data to that bucket, new objects don't show that the change took effect, so ask your Anthropic account team before you send real traffic.